Can every customer of a corporate learning marketplace import their staff's Claude courses? The developer adding an "import" button assumes so, until a test key fails with a complaint about the kind of organization.

The import reads Claude Academy enrollments from the Admin API at `GET /v1/organizations/academy/enrollments`, and that endpoint works only for Claude Enterprise organizations. A key that belongs to any other type gets this 400 error:

```text
this endpoint is not supported for this organization type
```

Retrying or adjusting parameters changes nothing; the request needs a key from a Claude Enterprise organization. One group of customers is excluded even so. If an organization has HIPAA readiness enabled, the endpoint isn't available to it and returns a 404, and no fix exists. The marketplace's import screen should therefore state the Claude Enterprise requirement and explain that organizations with HIPAA readiness enabled can't use the import.